A travel-planning chat app tidies its history before each request. When a traveler changes dates, the code goes back and rewrites the earlier message to show the new ones. The app also returns the model's earlier replies in full, including the reasoning portions, and it is moving from Claude Haiku 4.5 to Claude Haiku 5.5.

Those reasoning portions are `thinking` blocks. On Claude Haiku 5.5, changing earlier turns of a conversation invalidates thinking blocks, a breaking change from Claude Haiku 4.5. Any application that sends thinking blocks back to the Claude API must keep its conversations append-only: new turns go at the end, and existing turns stay as they were. For the travel app, the new dates belong in a fresh user turn at the end of `messages`, with the original message left untouched.